**Q: Which words get Claude to pick up the merger-model skill?**

Six trigger phrases are listed in the description of the merger-model skill, which sits in the investment-banking plugin of Anthropic's anthropics/financial-services repository on GitHub. They are "merger model", "accretion dilution", "M&A model", "pro forma EPS", "merger consequences" and "deal impact analysis". A request such as asking for the pro forma EPS (earnings per share) of a proposed acquisition contains one of these phrases. The skill they trigger builds accretion/dilution analysis, which shows whether an M&A transaction raises or lowers the acquirer's EPS.